Two subsidiaries run the same checking service for Claude. Omar notices that the newer one sees the actions the model asks to take before they run, while the older one sees only prompts.

The difference shows in the Compliance API activity feed (`GET /v1/compliance/activities`). Inference hooks send requests to an organization's endpoint for a verdict, and `inference_hooks_config_updated` carries `validate_tool_calls`. When it is on, tool calls the model requests are also sent to the endpoint before they run, and the verdict is applied as it is for prompts.

Null means tool calls are not validated. Either nothing has been saved for the setting, as in a configuration created before it became available, or it is not yet available to the organization. A configuration created once the setting is available starts with it on by default. Tool calls are also not sent when `validate_prompts` is off.